**Command hooks and prompt hooks compared**

The plugin-structure skill in Anthropic's plugin-dev plugin (claude-plugins-official repository) illustrates two kinds of hook in the `hooks/hooks.json` of its advanced example, the invented `enterprise-devops` Claude Code plugin. A hook is an action tied to an event such as `PreToolUse`.

| | Command hook | Prompt hook |
|---|---|---|
| Declared with | `"type": "command"` | `"type": "prompt"` |
| Main field | `command` | `prompt` |
| Field content | A line that runs a shell script | Natural-language evaluation instructions |
| Own `timeout` | Yes | Yes |

The `Bash` tool gets one of each. After Bash use, a `PostToolUse` command hook updates status:

```json
{
  "type": "command",
  "command": "bash ${CLAUDE_PLUGIN_ROOT}/hooks/scripts/workflow/update-status.sh",
  "timeout": 15
}
```

Before Bash use, a `PreToolUse` prompt hook asks for a safety evaluation:

```json
{
  "type": "prompt",
  "prompt": "Evaluate if this bash command is safe for production environment. Check for destructive operations, missing safeguards, and potential security issues. Commands should be idempotent and reversible.",
  "timeout": 20
}
```

A command hook needs a file to point at. The example keeps those references portable by starting each script path with `${CLAUDE_PLUGIN_ROOT}`, and it sorts the scripts into `security/`, `quality/` and `workflow/` beneath `hooks/scripts/`. The `SessionStart` hook follows the same convention: under matcher `".*"` it runs `bash ${CLAUDE_PLUGIN_ROOT}/hooks/scripts/security/validate-permissions.sh` with a `timeout` of 20.

The prompt hook carries its instructions inline in the JSON and names no script. It is the only prompt-type hook in the file, and the other five hooks are commands.